An app name, a version number and a URL in parentheses make up the example of how an integration labels its requests to Claude Platform's legacy Usage and Cost API:

```text
User-Agent: YourApp/1.0.0 (https://yourapp.com)
```

Anthropic suggests sending this because it gives insight into usage patterns. The advice is aimed at developers who build integrations on that API, which serves Claude Console organizations, and the header that carries the label is `User-Agent`.